# Troubleshooting return types in the Anthropic Go SDK's beta methods

These entries cover type mismatches in Go code that calls `client.Beta` methods of anthropic-sdk-go.

**Assigning `StreamEvents` to two variables does not compile.** The method `client.Beta.Sessions.Events.StreamEvents` streams a session's events from GET /v1/sessions/{session_id}/events/stream. Its signature has one return value, `*ssestream.Stream[anthropic.BetaManagedAgentsStreamSessionEventsUnion]`, and no trailing `error`.

```go
var params anthropic.BetaSessionEventStreamParams

// Does not compile:
// stream, err := client.Beta.Sessions.Events.StreamEvents(ctx, sessionID, params)

stream := client.Beta.Sessions.Events.StreamEvents(ctx, sessionID, params)
```

**A helper typed for `pagination.PageCursor` rejects the session list.** `client.Beta.Sessions.List(ctx, params anthropic.BetaSessionListParams)`, which calls GET /v1/sessions, uses another page type: `*pagination.BidirectionalPageCursor[anthropic.BetaManagedAgentsSession]`. The lists of environments, environment work, agent versions and session events all come back as `pagination.PageCursor`, so a helper written for those four does not fit sessions.

**The element type of an agent's version list is unexpected.** Each element is an `anthropic.BetaManagedAgentsAgent`. `client.Beta.Agents.Versions.List(ctx, agentID, params anthropic.BetaAgentVersionListParams)` calls GET /v1/agents/{agent_id}/versions and returns `*pagination.PageCursor[anthropic.BetaManagedAgentsAgent]`. A call such as `Versions.Get` fails to compile because `List` is the sole method under `client.Beta.Agents.Versions`.

**Work statistics are treated as a page.** For an environment's self-hosted work, `client.Beta.Environments.Work.Stats(ctx, environmentID, query anthropic.BetaEnvironmentWorkStatsParams)` calls GET /v1/environments/{environment_id}/work/stats and returns a single `*anthropic.BetaSelfHostedWorkQueueStats`. The paged call is `client.Beta.Environments.Work.List(ctx, environmentID, params anthropic.BetaEnvironmentWorkListParams)`, which requests GET /v1/environments/{environment_id}/work and returns `*pagination.PageCursor[anthropic.BetaSelfHostedWork]`.